**I wrote `/^(low|high)$/` in a mock's `expect:` and the case won't load. It's valid JavaScript, so why?**

In Claude Code plugin evals (`claude plugin eval`), a `/regex/` in a mock's `expect:` input guard uses a small dialect that is checked when the suite loads. It allows:

- literal characters, `.`, escapes such as `\d`, and classes such as `[a-z]`
- `*`, `+`, `?` and `{m,n}` forms, each applied to one character, escape or class
- an optional leading `^` and trailing `$`
- only the flags `i` and `s`

Groups, alternation, backreferences, lookaround and other flags fall outside it. Such a pattern keeps the case from loading, so the case scores 0 and the error names the pattern. Yours has a group and an alternation. Replace it with a list of literals: `[low, high]`.